**How to start a review with /product-legal:launch-review**

These steps describe the opening stages of the launch-review skill in the product-legal plugin of Anthropic's claude-for-legal repository.

**1. Call the skill.** Run `/product-legal:launch-review` and pass a PRD (product requirements document) file, a Drive link or a tracker ticket ID, for example `/product-legal:launch-review PROJ-1234`. Questions such as "can we ship this", "review this launch", "legal review for [feature]" and "what are the legal issues with [product]" are the cases it is meant for.

**2. Have the inputs ready.** The skill gathers the PRD, a spec or design document if it is separate, the marketing plan if one exists, the launch date and the launch tracker ticket. The date is used to calibrate urgency. When a Jira or Linear MCP connection is available, the skill pulls the ticket history too, since earlier comments often carry context missing from the PRD.

**3. Expect plain-English questions first.** Before any checklist, Claude is directed to state what the thing does and who uses it: existing users, new users or a new segment. It also separates what is new from what extends something already reviewed, and notes any new data, vendors, claims or jurisdictions.

**4. Expect an AI check.** Ahead of the framework walk, the skill has Claude look for AI in any form: a third-party model, an internally built model, an AI-powered vendor feature, automated scoring or classification, generative content, recommendations or predictions. The check applies even when the PRD never says "AI". Words such as "intelligent", "automated", "personalized", "generated" and "suggested" count as tells.